**Decision guide: does the myiDecide Builder plugin match the job?**

These questions help a Claude user check a presentation task against what the Claude marketplace listing for myiDecide Builder describes.

*Is the presentation an interactive myiDecide presentation?*
That is the kind of work the plugin is described as doing. iDecide Interactive, its maker, presents it as a way to build and edit these presentations directly in the myiDecide Builder.

*Is the job a new presentation or a change to an existing one?*
Both cases are in scope. The plugin includes the skill `idecide-presentation-builder`, which either builds or edits, working directly in the myiDecide Builder at my.idecide.com. The skill runs a full intake, and one of its questions is whether the user is building new or editing. Creating the new presentation is also among the things the skill does.

*Which pieces of the presentation need work?*
Compare the task with the plugin's stated coverage: script, bespoke slide design, stock video, narration and menu wiring. A user who needs a script written, narration added and menus wired is asking for three of those five items.

*Who is behind the plugin, and has anyone checked who they are?*
The listing credits iDecide Interactive and gives the developer tier as Verified. In the Claude marketplace, a Verified plugin is one that comes from a developer whose identity Anthropic has verified.

A user whose task fits these answers can find the plugin under the name myiDecide Builder in the Claude marketplace, where its page offers "Add to Claude".